The Customer.io connector for Claude does not require an existing Customer.io account before setup begins. Its Claude marketplace listing addresses newcomers directly: "New to Customer.io? Create your account while you connect." A person who has never used Customer.io can therefore sign up for an account during the same process that links the connector to Claude.